The charges for one veterinary clinic's visit summaries keep landing on the software vendor's own Anthropic bill, although the worker's `ANTHROPIC_AUTH_TOKEN` holds that clinic's token. The vendor uses Linked billing, part of the Claude Platform OAuth beta, where each linked customer has an OAuth access token that can bill only that customer.

A leftover `ANTHROPIC_API_KEY` in the same process explains it. With both present, two kinds of client send the key in place of the token: the `ant` CLI, and any Anthropic SDK client that reads the token from `ANTHROPIC_AUTH_TOKEN`. The Claude API authenticates the request with the key it receives, so the call is no longer confined to the clinic. Unsetting `ANTHROPIC_API_KEY` wherever a customer's access token is in use removes the cause.